`GET /v1/organizations/rbac_roles/{rbac_role_id}/permissions` is the Claude API endpoint named List RBAC Role Permissions. It lists the permissions that an RBAC Role grants, and the role in question is identified by the `rbac_role_id` segment of the path. Anthropic documents the endpoint in the beta organization section of the Claude API reference, under RBAC roles.

```
GET /v1/organizations/rbac_roles/{rbac_role_id}/permissions
```